**After a signing key rotation, do I need to discard my saved checkpoint and re-verify the whole Access Transparency log under the new key?**

No. Your saved checkpoint still works as a starting point in the transparency log (beta), because the append-only proof from it to a newer checkpoint is independent of which key signed the saved one.

Two checks are enough. Verify one checkpoint that the new key signed, then verify a consistency proof, which shows the log only grew, leading from your saved checkpoint to that one. Each checkpoint commits to the log's entire history through a Merkle tree hash, so those two checks together cover every earlier entry as well.